Someone forwards an HTML file to a new engineer on a library-catalog search assistant. It starts straight with a table, and she cannot tell which run it describes, when it was made, or whether 4.2 is good.

Custom pages in Claude's eval and hillclimb workflow say what they are at the top. The header gives the build time and one plain sentence on what the page shows. It also lists the flow (the named eval run), cases x reps, the grader and the model, including whichever of those exist so far. A page built before grading is set up simply has fewer of them.

Any score gets two explanations: what it measures and which way is better. A sentence such as "Irrelevant titles per answer; lower is better" would have answered the engineer's last question.